**Questions and Answers on the xlsx Skill's Python Patterns**

The xlsx skill serves the Excel agent in `excel-demo`, a folder of the repository anthropics/claude-agent-sdk-demos.

*Which library does the skill prefer for which job?*
It rates openpyxl best for complex formatting, formulas and Excel-specific features. It rates pandas best for data analysis, bulk operations and simple data export. With `pd.read_excel`, it suggests `dtype={'id': str}` against type-inference issues, `parse_dates` for date columns and `usecols` for reading specific columns of large files.

*How does starting a new file differ from opening one?*
A new file begins with `wb = Workbook()` followed by `sheet = wb.active`. An existing file is opened with `load_workbook('existing.xlsx')`, which preserves formulas and formatting, and a sheet is selected with `wb.active` or `wb['SheetName']`.

*How does content get into a sheet?*
A cell accepts a value or a formula string, as in `sheet['B2'] = '=SUM(A1:A10)'`. The call `sheet.append(['Row', 'of', 'data'])` adds a row, and `wb.save('output.xlsx')` writes the file.

*How are several sheets handled?*

```python
for sheet_name in wb.sheetnames:
    sheet = wb[sheet_name]
```

*Which calls change a workbook's structure?*
`sheet.insert_rows(2)` inserts a row at position 2, `sheet.delete_cols(3)` removes column 3, and `wb.create_sheet('NewSheet')` adds a sheet.

*How is a cell styled?*
Three classes from `openpyxl.styles` do the work. A cell's `font` takes `Font(bold=True, color='FF0000')`, its `fill` takes `PatternFill('solid', start_color='FFFF00')`, and its `alignment` takes `Alignment(horizontal='center')`. The statement `sheet.column_dimensions['A'].width = 20` sets the width of column A.